A university lab technician runs a virtual classroom made in Unreal. A lecturer has scheduled a Zoom session, and the technician needs to tell the application which meeting it should enter.

That job belongs to `ZOOM_MEETING_NUMBER`, described in the Unreal Meeting SDK environment variables reference of the partner-built Zoom plugin in the GitHub repository anthropics/knowledge-work-plugins. The variable holds the meeting identifier. Its requirement is listed as "Join/start", meaning it is needed both when joining a meeting and when starting one.

There are three places to get the value: the Zoom invite, the web portal, or the Meetings API. The lecturer has already forwarded the invite, so the technician copies the meeting number from it and sets `ZOOM_MEETING_NUMBER`. Without the invite, the web portal or the Meetings API would supply the identifier.